# Code review: taskpane URL for an Office agents manifest

**Context.** The change sets a custom OpenTelemetry collector for a direct provider deployment of Office agents, Claude's Microsoft Office add-in, running through a gateway. The submitted taskpane URL in the custom add-in manifest reads:

```
https://<addin-host>/taskpane.html?otlp_endpoint=https://otel-collector.your-domain.com/v1/traces&otlp_headers=Authorization=Bearer <token>
```

**Comment 1: drop the path.** `otlp_endpoint` takes the collector's HTTPS base URL. The add-in appends `/v1/traces` on its own, after stripping any trailing slash, so the path should not be included. Don't leave the key blank either: when it is empty or unset, no custom collector is configured and default behavior applies.

**Comment 2: encode the values.** Manifest parameters must be URL-encoded, and the space after `Bearer` is raw. The optional `otlp_headers` key uses `key1=value1,key2=value2`, the same layout as `OTEL_EXPORTER_OTLP_HEADERS`. The corrected URL is:

```
https://<addin-host>/taskpane.html?otlp_endpoint=https://otel-collector.your-domain.com&otlp_headers=Authorization=Bearer%20<token>
```

**Comment 3: check the scope.** Values in the manifest apply to every user who installs it. If users need different values, one alternative is a bootstrap endpoint, an organization-hosted JSON endpoint called at startup. Its URL is set with `bootstrap_url` in the manifest URL parameters or with an Entra `extn.bootstrap_url` claim. When an Entra ID token has been acquired, the add-in forwards it as a Bearer authorization header, so the endpoint can verify who is asking before it returns that user's configuration.

**Comment 4: consider the plugin.** The recommended and fastest setup path is the claude-for-msft-365-install plugin for Claude Code, from the anthropics/financial-services repository on GitHub. It walks through manifest generation, Entra extension attribute registration, and a bootstrap endpoint with `otlp_endpoint` and `otlp_headers` pre-wired.